The Claude memory setting "include sensitive topics in memory" comes with two rules once it is turned on, per Anthropic's August 25, 2026 announcement. First, the user sees a notice each time Claude saves something on a sensitive topic, such as health or religious beliefs, to memory. Second, it works only going forward: anything from before the setting was turned on is not saved retroactively.